**Q: I pushed `defaultModelEffort` to everyone on Claude Desktop on 3P, assuming it was enforced. Some people are still running at a different effort. Bug?**

That is expected. In Claude Desktop on 3P (third-party), `defaultModelEffort` (since version 2.110.0) sets only the level that the default model, the first listed one, starts at. A user's own effort choice for that model still applies unless you also turn on `alwaysStartWithDefaultModel`, which starts each new conversation or task on the default model and effort. Even then, users can change both afterward.

Check Code separately, the part of the app where Claude writes and runs code. There, the `CLAUDE_CODE_EFFORT_LEVEL` environment variable or `effortLevel` in Claude Code's settings takes priority over `defaultModelEffort`.